Testing whether a Claude Platform MCP tunnel (research preview) works is done through a Managed Agent or the Messages API. A direct HTTPS request to the proxy is the wrong check, since the proxy listens with plaintext WebSocket and carries TLS within that stream. For this reason `curl https://<proxy>:8080` fails by design, reporting `wrong version number`.